**Capabilities** is the Claude Console page, found at `https://platform.claude.com/settings/capabilities`, where an organization's web search and web fetch settings are managed. Those settings also apply in Claude Managed Agents sessions. If an admin turns off one of the tools there, calls to `web_search` or `web_fetch` (whichever was turned off) return an error result to the agent. The session is not stopped by this and continues running.